Centralized Management lets a parent organization read Claude usage and cost across its child organizations in one report. The request goes to the Usage and Cost Analytics API (beta), and it needs an API key that has the `read:analytics` scope and was created at the parent organization level. This capability belongs to the Analytics API, not to the legacy Usage and Cost API.